**An unaccepted character in a Claude Code skill's shell command**

A skill in Claude Code can embed shell commands that execute as the skill loads, using the `` !`<command>` `` syntax. One character that the tool refuses, in any one of those commands, causes an error of its own, which is resolved by finding the character and deleting it from the command. Claude Code reports this situation with the message `No shell command in <name> was run`.